`agent`, a field in the body of `POST /v1/sessions`, accepts two reference shapes in Claude Managed Agents (beta `managed-agents-2026-04-01`). One is a bare string containing the ID of an existing agent. The other is an object with the keys `type`, `id` and `version`. In either case the agent must have been created first.

String form:

```json
"agent": "agent_abc123"
```

Object form:

```json
"agent": { "type": "agent", "id": "agent_abc123", "version": 1 }
```